**Why a sandbox variable shows a placeholder instead of the secret**

Code in a Claude Managed Agents sandbox that inspects a vaulted environment variable finds an opaque placeholder and not the actual value. Requests to the credential's allowed hosts still carry the secret, because the placeholder is swapped for it at egress, once the request is on its way out of the sandbox. The variable's name comes from the credential's key, `secret_name`. The vault credential type that behaves this way is `environment_variable`, which self-hosted sandboxes do not yet support.